**The shape of one message in a Bedrock `converse` call**

*Q: Message format for `client.converse` with Claude, in Python? Not sure how to lay out role and content.*

Each message for the Amazon Bedrock `converse` call is a dictionary with two keys. The `role` key says who is speaking and is either `"user"` or `"assistant"`, where assistant means Claude's replies. The `content` key holds a list of blocks, and a text block is a small dictionary with a `text` key. A text message from the user looks like this:

```python
text = "What's 1+1?"
message = {"role": "user", "content": [{"text": text}]}
```

Notice that the text sits inside a dictionary, which in turn sits inside a list. A message recording Claude's answer uses the identical structure with `"role": "assistant"`.